**I assumed I'd have to add a new redirect URI in Entra before developers use Claude Code with our Foundry interactive sign-in. Which one do I add?**

Probably none. In-app Entra ID sign-in from Claude Code (2.1.345 and later, configured in the Enterprise Admin Console) needs nothing more registered when **Entra ID sign-in flow** is `device-code`, empty, or `browser`:

- **`device-code` or empty**: the app registration needs **Allow public client flows**, just as Claude Desktop does.
- **`browser`**: Claude Code uses `http://127.0.0.1/callback`, the redirect URI that you already registered for Claude Desktop.

The `broker` flow is different. There, Claude Code signs developers in only after you allow browser sign-in in place of the broker, which needs a redirect URI ending in `/gateway-sign-in/callback`.